**Cross-event workflows**

A cross-event workflow, in the advanced reference of plugin-dev's hook-development skill, coordinates Claude Code hooks across different events. The example uses three. At SessionStart a hook sets `/tmp/test-count-$$` and `/tmp/build-count-$$` to 0. At PostToolUse a hook adds one to the test count when the tool is `Bash` and its `.tool_result` contains "test". At Stop a hook checks the count. The PostToolUse step is:

```bash
if [ "$tool_name" = "Bash" ]; then
  command=$(echo "$input" | jq -r '.tool_result')
  if [[ "$command" == *"test"* ]]; then
    count=$(cat /tmp/test-count-$$ 2>/dev/null || echo "0")
    echo $((count + 1)) > /tmp/test-count-$$
  fi
fi
```